**Which tools execute again when a capture is resent**

Resending a recorded Claude API request, as in a preserved-thinking test on Claude Haiku 5.5 that checks whether thinking blocks survive history edits, leaves the harness's own tools idle. Their results are already stored in the captured messages. A fresh search or code run can still happen, because some tools declared in the request execute on the API side whenever the model calls them. Those are the server-side tools: web search, code execution and MCP connectors.